# Division of labor: the Claude SDK thread helper and your code when a turn goes wrong

The SDK thread helper manages message threads, the beta Messages API feature that stores a conversation so later requests send only new messages. It creates the thread, continues it, and adds the `message-threads-2026-08-12` header. Its handling of bad turns covers some cases fully and others partly.

## Handled for you

- **Refusals.** Continuing after `stop_reason: "refusal"` is unsafe, since the server might have the refused turn and no continue request can take it out. The helper discards that turn and opens a new thread on its next turn. Your part is to rephrase the message or leave it out.
- **Fallback responses (Claude API).** When `usage.iterations` shows a `fallback_message` entry, the helper resends the full conversation as a create request with the same `model`, `fallbacks`, and other parameters. The new thread is stored if the requested model answers. Should a fallback model answer again, the step repeats next turn. Sticky routing, which might send such create requests directly to the fallback model for about an hour, can turn this into a full upload on every turn.

## Left to your code

- **Detecting a schema mismatch.** It is rare. Models later than Claude 5.5 can signal it with `schema_enforcement_failed`, or with an `error` event when part of a strict tool call has already streamed. A dropped stream that used a strict tool or a JSON output format gets identical treatment.
- **Holding back.** Execute none of that response's tool calls, and abandon the thread whether or not the response was stored.
- **Cleaning the history.** The helper can keep the faulty response. Look at its params: if they end with that `assistant` message, delete it from `messages`, so the new create request ends with your last message.